After a round of customer interviews, Lena has two documents to produce: a summary of what users said, and a spec that the developers can build from. She is a UX researcher who also covers design, and she usually reorganizes both documents by hand before a review.

Two skills in the Design plugin for Claude Cowork match these tasks. The /research-synthesis skill synthesizes user research into themes, insights and recommendations, so it handles the interview summary. The /design-handoff skill generates developer handoff specs from a design, so it handles the document for the engineers. The plugin's skills are already shaped to the section order that most design reviews expect. Lena adds the Design plugin and runs each skill for its task, provided the plugin is available to her; where an admin manages plugins, it might not be yet.